# Worked Example: Paid Campaign Metrics and Acquisition Cost

This example applies the paid advertising formulas from the performance-report skill, part of the marketing plugin in Anthropic's knowledge-work-plugins repository. The figures are hypothetical: a campaign spends $4,000, earns 200,000 impressions and 4,000 clicks, produces 100 conversions, and brings in $12,000 of revenue.

**Click-through rate (CTR)** is clicks / impressions: 4,000 / 200,000 = 2%. The skill reads this as a sign of ad creative and targeting relevance.

**Cost per click (CPC)** is total spend / clicks: $4,000 / 4,000 = $1.00.

**Cost per mille (CPM)** is the cost per 1,000 impressions: $4,000 / 200 = $20. It indicates awareness cost efficiency.

**Conversion rate** is conversions / clicks: 100 / 4,000 = 2.5%. The skill ties it to the effectiveness of the landing page and the offer.

**Cost per acquisition (CPA)** is total spend / conversions: $4,000 / 100 = $40, a measure of full-funnel cost efficiency.

**Return on ad spend (ROAS)** is revenue / ad spend: $12,000 / $4,000 = 3.

CPA is a different figure from customer acquisition cost (CAC), which the skill lists among its overall marketing and pipeline metrics. CAC divides total marketing plus sales cost by new customers. If the same hypothetical company spends $60,000 on marketing and sales together and gains 120 customers, its CAC is $500. The related CAC payback period counts the months needed to recover CAC from revenue and signals unit economics health. The same group holds pipeline generated, the dollar value of opportunities created, and pipeline velocity, which is how fast deals move through the pipeline.